Two Vertex projects running identical code can respond differently to an edited conversation. The one whose first Claude usage falls on or after August 31, 2026 is subject to the 400, and the older one may or may not be. Bedrock accounts follow the same date. This is how Claude Fable 5.1 enforces preserved thinking (edits to earlier turns invalidate thinking blocks) on those platforms. A beta offers opt-in controls on Vertex, Bedrock, Claude Platform on AWS and the Claude API, but it is unconfirmed on Foundry.